**Q: Can srt inspect HTTPS requests, not only hostnames? Runtime requirements?**

It can, through the experimental `network.tlsTerminate` setting. When it is set, Anthropic Sandbox Runtime (srt) terminates HTTPS CONNECTs in-process, so it can see the decrypted requests and filter them via `network.filterRequest`, which library consumers set. An empty object sets it:

```json
{
  "network": {
    "allowedDomains": [],
    "deniedDomains": [],
    "tlsTerminate": {}
  }
}
```

TLS termination needs Node, or Bun 1.4 or later. On an older Bun, `SandboxManager.initialize` throws. srt as a whole is a beta research preview whose APIs and configuration formats may evolve.